**Q: Python SDK, `claude-opus-5-6`. What exactly goes in the request so I get status text I can show in my UI?**

**A:** Two things: a `display` value inside `thinking`, and a beta name. Set `thinking` to `{"type": "adaptive", "display": "updates"}` and send the beta header `thinking-display-updates-2026-08-18`, which the Python SDK accepts through `betas`. With both present, Claude's progress updates arrive as `thinking` blocks, and any such block that has text in it is an update. The feature is in beta.

```python
client = anthropic.Anthropic()

response = client.beta.messages.create(
    model="claude-opus-5-6",
    max_tokens=16000,
    betas=["thinking-display-updates-2026-08-18"],
    messages=[{"role": "user", "content": "Find out why app.py fails at startup."}],
    thinking={"type": "adaptive", "display": "updates"},
)

for block in response.content:
    if block.type == "thinking" and block.thinking:
        print(f"[update] {block.thinking}")
```